Some oncology trials keep giving the intervention after disease progression because participants have no available therapeutic alternatives. Writers facing this are advised to consider alternative designs with a rollover to a continued treatment arm, and to include suitable instructions for carrying it out. The advice accompanies a broader request to state the starting dose, the schedule, and the longest and shortest duration for continuing participants, for intervention and control alike. Both appear in Section 6.1.2 (Dosing and Administration) of the FDA Clinical Protocol Template in the anthropics/healthcare clinical-trial-protocol skill.